**Choosing a reply to a parked MCP elicitation**

The right reply to an MCP server's parked question depends on its mode. For a form, you supply the fields as JSON or as `key:=value` pairs such as `approved:=true`, or you refuse with `--decline`, which works for forms only. For a URL, you pass `--done` once you have finished, because the experimental MCP Inspector client `mcpdo` does not auto-accept URL mode. `--cancel` works in both modes. All four replies go through the `elicitation/respond` subcommand, together with the question's `elicitationId`:

```bash
mcpdo elicitation/respond <elicitationId> --done
```